A computer science student studying test design notices that a test passes even though the assembled message holds more fields than the file it is compared with. She is reading the shared accumulator fixtures of the Anthropic SDK for PHP, in anthropics/anthropic-sdk-php, which test the code that folds stream events into one message.

The comparison file is `<case>.json`. It holds the expected accumulated message in non-streaming shape, the form that the non-streaming endpoint returns. Tests assert that this expected message is a deep subset of the message actually accumulated from the stream captured in `<case>.txt`. The check runs from expected to actual: every key of an expected object must be present in the actual value and match recursively. That direction explains her observation, since the rule is stated over the expected keys only.